Priya is the only security analyst at a ten-person startup. She wants to hear about it when an agent suddenly pulls far more records than usual, without reading every raw alert herself. Foundation-tier anomaly detection in Anthropic's Zero Trust for AI agents guide fits this setup: threshold-based alerts for obvious deviations, backed by an automated first-pass triage. She defines thresholds for metrics such as API call rates, data access volumes and error frequencies, and an alert fires when one is exceeded. Each alert then passes through an automated first-pass investigation before a human sees it. The guide's reason for detecting anomalies early is that the warning comes before a compromised agent causes significant harm.